A film post-production house runs two installs of the stack that links Claude to its render-queue server. The editor's connector won't load tools, and the proxy's log has no trace of the attempt.

A route mismatch can explain that. In a Claude Enterprise MCP tunnel, a request for an unknown name doesn't reach the proxy. The subdomain in the connector URL must match a route in each install, so a route added to only one of the two isn't enough. Either correct the URL or add the route where it's missing. On Docker Compose, the subdomain must also be under `servers` in `config/tunnel-client.yaml`.

Check the end of the URL as well. It has to include the MCP server's own path, such as `/mcp`, if that's where the render-queue server listens.